**Pre-run checklist for a C# program that calls Claude**

Work through these four checks before the first run of a project that uses the Anthropic C# SDK.

1. **Is the package referenced?** Run `dotnet add package Anthropic` in the project folder. The client type, `AnthropicClient`, comes in with `using Anthropic;`.

2. **Can the client find a credential?** Writing `AnthropicClient client = new();` passes no options, so the client looks to the environment. It accepts `ANTHROPIC_API_KEY`, `ANTHROPIC_AUTH_TOKEN`, or a profile saved by `ant auth login`. For local development this form is preferred, since it keeps keys out of the code.

3. **Does anything assign `ApiKey`?** Search the project for it. Any assignment to that property, null included, makes the client skip the `ant auth login` profile. Keep such an assignment only where one particular key has to be injected, and never write the key as a literal.

4. **Is the request filled in?** `client.Messages.Create` takes a `MessageCreateParams` from `Anthropic.Models.Messages`. Give it a `Model`, a `MaxTokens` value and `Messages`, and await the call.

A `Program.cs` that passes all four checks looks like this:

```csharp
using System;
using System.Linq;
using Anthropic;
using Anthropic.Models.Messages;

AnthropicClient client = new();

var parameters = new MessageCreateParams
{
    Model = "claude-opus-5-6",
    MaxTokens = 16000,
    Messages = [new UserMessageParam { Content = "Name three prime numbers above 50." }]
};
var response = await client.Messages.Create(parameters);

foreach (var text in response.Content.Select(b => b.Value).OfType<TextBlock>())
{
    Console.WriteLine(text.Text);
}
```

The `UserMessageParam` is the user's turn, and the final loop prints the text blocks of the reply.